The delegation diligence loop is a method for building confidence in an AI's data analysis. Claude Academy's Claude 101 course teaches it through a video borrowed from Anthropic's AI Fluency for nonprofits course. You give the AI data that you have already analyzed yourself and see whether it reaches your results. The two halves of the name feed each other: diligence is the checking of what the AI can actually do, and delegation is the choice of what to hand over. Findings from the checking can change what you delegate next time.